**Format and units for reporting the pointer location**

*My OS returns the pointer in native display pixels, but I downscale screenshots. Which numbers go back to Claude, and as what?*

Reply with short text, using screenshot pixels. In the `computer_toolset_20260801` toolset on the Claude API, the request looks like this:

```json
{
  "type": "tool_use",
  "id": "toolu_01Ekh3vqB6yTs2mNc4Rw8pLd",
  "name": "cursor_position",
  "toolset_name": "computer",
  "input": {}
}
```

The `cursor_position` member takes no parameters. Your application answers with a brief text result that states the location, for example `X=512, Y=384`. The position is in the pixel space of the full-display screenshots that you return, with the origin at the top left. Because you downscale, convert the native values into that space before writing the text.